**Which setting controls longer tasks in Claude Desktop on 3P?**

An administrator of Claude Desktop on 3P (third-party) who wants to control whether Claude takes on longer work, like research, analysis or documents, may find an older "Allow tasks" switch in the managed configuration. That switch is on unless changed and dates from release 1.9659.0. Its replacement is `desktopHome`, which is the key to use now. The older boolean, accepted until December 17, 2026 and marked deprecated, is named `coworkTabEnabled`.